Three days after restoring a database backup is too soon to resume automatic file deletion if your self-hosted Claude Managed Agents deployment normally uses a 7-day limit. After any restore, that deletion can remove `/workspace` files that you still need. The rule is to let one full length of your usual limit elapse since the restore, and only then re-enable idle cleanup, provided the deployment isn't running 0.17.x or earlier. Copy the files worth keeping before you do.